**Our service lives on one host, but I only want the Claude Tag credential sent to a couple of routes. Is there a way?**

Use `path_prefixes`, an optional body field of the Claude API's beta Create Bundle Credential endpoint. Claude Tag then sends the Bundle's credential only to paths that begin with one of the listed prefixes. You may give at most 8 entries. Each must start with `/` and be no longer than 128 bytes.

```json
{ "path_prefixes": ["/orders/", "/invoices/"] }
```

Be careful with the empty case. An empty list does not block anything: both `[]` and null allow every path on the credential's `allowed_hosts`.